`--ca-dir` on the Docker Compose `setup` service, like `caSecret` in Helm values, marks a Claude Enterprise MCP tunnel that was deployed with a supplied certificate authority (CA) and its key. Its replacement procedure is "Replace your own CA". By contrast, `serverCertSecret` in Helm values marks a supplied server certificate, which has no counterpart on the Compose `setup` service and uses "Replace the CA of your server certificate". Every `kubectl apply` or Kustomize install follows that last procedure, with the Helm steps.